Brief-section-drafter, a skill in the litigation-legal plugin of Anthropic's claude-for-legal repository, places a non-lawyer gate at the filing of a brief. Drafting does not require the gate, and the gate runs at the filing step regardless of who triggers it. Claude is told to read `## Who's using this` in this file:

```
~/.claude/plugins/config/claude-for-legal/litigation-legal/CLAUDE.md
```

If the Role there is Non-lawyer, Claude asks whether an attorney has reviewed the draft, and it must not treat the draft as filing-ready without an explicit yes.